# Troubleshooting Claude Code sessions started through a corporate launcher

These entries apply when `CLAUDE_CODE_PROCESS_WRAPPER` (Claude Code v2.1.208 or later) or the `processWrapper` setting (v2.1.210 or later) points at a launcher, the script Claude Code places in front of processes it starts from its own binary. On Windows the variable is ignored.

**First check.** In a session, `/status` has a Self-exec entry with the resolved launch command and a warning when the running background service differs from it. If you have unset the variable, that entry disappears; use `claude daemon status` in a shell, which reports the same information either way.

**Agent view shows a failed session and names the launcher.** This happens when the script forks a child and exits. The resulting Claude Code process is an orphan the background service can't track, and the service reaps what was left. Make `exec "$@"` the script's final command so that it replaces itself with Claude Code.

**Sessions break and `/status` reports a launcher mismatch.** Look for code that rebuilds the environment from an allow list. The inherited environment carries the per-session authentication tokens, the model and provider selection, and `CLAUDE_CODE_PROCESS_WRAPPER`. Pass all inherited variables through to `exec`. Adding new ones, such as credentials, is allowed.

**A session hangs at startup.** A command ahead of the `exec` may be reading standard input, as a password prompt does, and waiting for input that never arrives.

**A session runs without its input and reports no error.** The same mistake can cause this: the command took input meant for Claude Code. In both cases, redirect that command's input from `/dev/null`.